**WSL sessions blocked after a Windows policy file appeared**

Data analysts at an energy consultancy run Claude Desktop on third-party (3P) on Windows, with their sessions inside Windows Subsystem for Linux (WSL). Their administrator, Renée, created `C:\Program Files\ClaudeCode\managed-settings.json` to set one variable, and the analysts' WSL sessions stopped working.

That file holds Claude Code managed settings, the administrator policy for Claude Code. Creating it on a Windows device where users run WSL sessions blocks those sessions until an administrator allows them. Renée allows them by setting `disableWslSessions` to `false` in machine policy (`HKLM`). This setting belongs to Claude Desktop, where it is an app-behavior key.

One limit remains after the sessions return. By default, the Windows file doesn't apply inside WSL, so the variable Renée added doesn't apply to the WSL sessions she has allowed.